**Updating an MCP tool policy mid-session (TypeScript Agent SDK)**

A policy such as `always_ask` on an in-process MCP tool (Agent SDK v0.3.301 or later) is not fixed for the life of a session. A TypeScript app can submit the server's config again with a different `tools` value, and Claude's next call to that server's tools follows it. One hazard comes with the update: other in-process servers, and servers added by a previous call of the same kind, are disconnected unless they are listed again. The function that takes the new config is `setMcpServers()`.

```typescript
// lifts the policies; records comes from createSdkMcpServer()
const lifted = { ...records, tools: [] };
```